**Which API reveals a tunnel token or retires a tunnel?**

A tunnel token sometimes has to be viewed or replaced, and a tunnel that is no longer used can be archived. For MCP tunnels on Claude Platform (research preview), one HTTP interface handles these jobs. It also creates new tunnels, lists the existing ones and registers certificate authority (CA) certificates. That interface is the Tunnels REST API, and its endpoints live at `/v1/tunnels`.